When Claude turns down a folder path for a Cowork task running on your computer, check whether the path passes through a link. The refusal happens if the link sits inside a folder that such a task uses and points somewhere beyond that folder. Pick the folder where it really is and connect that. This rule for connecting folders by path came with Claude Desktop v5.11492.0 on 2026-11-12.